A DevOps engineer's team uses HTTP hooks in Claude Code, hooks whose target is a URL. She wants them to reach only the team's hook server and services on developers' own machines, and so far she has enforced that by reading every settings change in review.

`allowedHttpHookUrls` limits which URLs HTTP hooks can target. Its value is an array of URL patterns in which `*` is a wildcard. The key is unset by default, which means any URL is allowed.

```json
{
  "allowedHttpHookUrls": ["https://hooks.example.com/*", "http://localhost:*"]
}
```

This list admits any URL under `https://hooks.example.com/` and any `http://localhost` URL. Arrays merge across settings files, and a covered hook runs only when its URL matches a pattern in the merged list. To cover hooks the organization deploys, the key must be set in managed settings; any settings file covers other hooks.